Resending an unchanged IP allowlist still uses up one of the 60 writes per minute that each organization gets on these beta endpoints of the Claude Admin API. Reads have a higher ceiling of 300 requests per minute for each organization. Calls to other Admin API endpoints fall under their own rate limits, apart from these two. A script that goes over either ceiling receives a 429 response and should pause for the time given in the `retry-after` header.